**Q: Under GDPR, does the pia-generation skill settle on one lawful basis for the whole feature? That was my impression.**

It works purpose by purpose instead. For regimes that require an identified lawful basis for processing, such as GDPR and UK GDPR, the pia-generation skill in Anthropic's claude-for-legal privacy-legal plugin tells Claude to identify the basis for each purpose. The options it lists are contract, legitimate interest, consent, legal obligation, vital interests, public task or other.

Claude is also told to research the specific requirements, along with any balancing-test or consent-standard expectations, and to cite controlling authority. This check is part of the intake that comes before the Privacy Impact Assessment is written.